An IT generalist at an architecture firm has been asked to wire Claude into an internal tool that drafts meeting recaps. The firm has a Microsoft Foundry resource, and he knows its name but has no address to send requests to.

The resource name forms the start of the hostname. On Microsoft Foundry, a request to the beta Create a Message endpoint of the Messages API goes to:

```
https://$ANTHROPIC_FOUNDRY_RESOURCE.services.ai.azure.com/anthropic/v1/messages
```

He puts his resource name in the `ANTHROPIC_FOUNDRY_RESOURCE` variable, and `.services.ai.azure.com` follows it. The path is `/anthropic/v1/messages`, which has an `/anthropic` segment that the direct Claude API path `/v1/messages` lacks. The request is a `POST` with a JSON body containing `max_tokens`, `messages` and the model `claude-opus-5-5`, and Anthropic's Microsoft Foundry example authenticates it with the header `api-key: $ANTHROPIC_FOUNDRY_API_KEY`.